A clinic manager is weighing whether to hire a second receptionist or extend the current one's hours. She has call counts and wage figures, and she worries that a tool offering ten viewpoints will bury her in ten generic paragraphs, most of them irrelevant to her case.

The listing for Genius Council, a Claude marketplace plugin by Lex from SigmaStudioz, describes two rules that address this. The plugin has ten named problem-solving habits, treated as council members, but it does not seat a member automatically. According to the listing, a member is seated, meaning it takes part, only when its habit or way of working changes the answer on the facts supplied. The listing also says that each seated member's take is built on the supplied numbers. For the manager, that means giving the plugin her actual call counts and wages along with the question.